Some code must run before a security boundary. A session cannot be negotiated without parsing the hello message, so that parser is in use, deliberately placed and impossible to gate. The only available treatment is auditing, with effort proportional to how exposed the code is. Among the attack-surface-analysis stages of the Claude Security plugin, code of this kind is covered solely by stage 2, the Early Reachability Audit.